`ListConnectors` is treated as unreliable evidence of absence by the `/pre-meeting` skill in Anthropic's Claude for Financial Advisors plugin. The skill says the tool can answer "No installed connectors found" even in a session with several live, working connectors, and that in some clients it renders a user-facing card rather than returning any data. It may therefore explain a gap Claude has already found, but it never establishes one. An empty result is read as unknown, never as "nothing is connected".